**Q: We already keep a CLAUDE.md in our repo. I assumed that was only for interactive Claude Code sessions and that the GitHub PR reviews ignore it. Right?**

No, Code Review for Claude Code (the GitHub pull request reviewer on Team and Enterprise plans) reads your repository's CLAUDE.md files too. When a pull request introduces a new violation of something stated in CLAUDE.md, Claude reports it as a nit-level finding. A nit, marked 🟡, is a minor issue that is worth fixing but isn't blocking.

The check also works in the opposite direction. If the PR changes code in a way that makes a statement in CLAUDE.md outdated, Claude flags that the docs need updating as well.